**Keeping the proxy's private keys off your machine after setup**

Private keys for a Kubernetes deployment belong in their Secret, with the local copies deleted as soon as they're there. Those copies start out on a trusted machine, in a folder freshly created under your home directory. You name that folder in the variable `DEST` and your own account in the variable `OWNER`, then run the script as yourself. The script in question is the CA script, which produces the certificate authorities and listener certificate that the self-hosted Agent Proxy for Claude Code, currently in public beta, needs in its pod.